# Schema note: a change log for Claude Tag Bundle automation

Our scripts call the Bundle endpoints of the Claude Tag API, a beta limited to Claude Enterprise organizations. A Bundle is a named set of access with optional instructions, attached to Slack channels or workspaces. The endpoints list, get, update, attach and detach Bundles, within attachment rules, text rules and the exclusion of Bundles that the API can't change. The log covers the three operations that write.

**Column: previous instructions.** An update swaps in the submitted text for the old one and appends nothing, so the script saves the earlier wording before it writes. A row whose new value is the empty string records a deliberate clear, because `instructions=""` removes the instructions.

**Column: target ID.** A Bundle target is one attachment. Detaching it returns three fields:

```json
{
  "type": "bundle_target_deleted",
  "bundle_target_id": "btgt_011CZkZpBv9yQd6wKhAr8MnU1CZkZwPd5fSj8tMxUr3ZcH",
  "id": "btgt_011CZkZpBv9yQd6wKhAr8MnU1CZkZwPd5fSj8tMxUr3ZcH"
}
```

One column is enough, as `id` and `bundle_target_id` carry an identical value.

**Column: Bundle ID.** The `capp_` ID is absent from that response, so the script copies it from the request.

**Rejected column: previous credential secret.** It was proposed as a parallel to previous instructions, but it can't be filled from the API. No Claude Tag API endpoint returns the secret of a credential.

**Cross-reference.** A Bundle change records Claude Tag Activity Feed events, which reviewers can consult alongside this log.